Keeping one particular MCP server out of Claude Code, whether you know it by its name, its URL or its command, is the job of `deniedMcpServers`. Stopping Claude Code from fetching claude.ai connectors is a different job, handled by `disableClaudeAiConnectors`. Neither key is reserved for administrators. A developer can set them in user, project or local settings, and an organization can set them in managed settings.